`BetaManagedAgentsDeleteSessionResource` is the object returned by the Claude API's beta Delete Session Resource endpoint (`DELETE /v1/sessions/{session_id}/resources/{resource_id}`). It confirms that a resource was deleted from a Managed Agents session. The object has three fields:

- `type`, with the value `"session_resource_deleted"`
- `session_resource_id`, the ID of the deleted session resource
- `id`, which is deprecated in favor of `session_resource_id`